You confirmed that a failed upload to Claude Platform's Plugins API was stored, yet members cannot use the plugin's skills. First rule out the version's content scan and the plugin's installation settings. The skills' registration with claude.ai may be unfinished. For a plugin that is not pinned, uploading the same files again reruns registration. For a pinned plugin, upload the files as a new version and set `served_version_id` to it. These steps belong to the troubleshooting procedure for an upload that returns `registration_pending`.